**Q: If a tool is deferred, can I send a stub with only its name and supply the schema later?**

No, send the whole definition. In the Claude API, `defer_loading: true` governs what enters Claude's context, not what goes in the request. A deferred tool stays out of Claude's initial context until Claude discovers it with the tool search tool (available on Claude 4.5 and later models), yet its name, description and input schema must all be present in the `tools` array:

```json
{
  "name": "get_weather",
  "description": "Get current weather for a location",
  "input_schema": {
    "type": "object",
    "properties": {
      "location": { "type": "string" }
    },
    "required": ["location"]
  },
  "defer_loading": true
}
```

The API needs that full definition server-side to run the search and to load the tool once it matches.